A small analytics product lets shop owners ask questions about their sales figures, and the developer wants Claude to run calculations itself instead of doing arithmetic in prose. While writing the product's data-handling notes, he needs to say what happens to the working data afterward.

The feature for running code is the Claude API code execution tool, used by calling `/v1/messages` with the `code_execution` tool. Code runs in persistent containers, and container data is retained for up to 30 days. The tool is not eligible for zero data retention (ZDR), whether Legacy ZDR or EFS ZDR, and it is not eligible for HIPAA readiness either.

His notes should therefore list a retention period of up to 30 days for container data. If he would prefer commands to run on his own servers, the client-side `bash` tool is eligible for both arrangements.